A newsroom's fact-sheet generator is being upgraded from `claude-fable-5` to `claude-fable-5-2`. It has logic that estimates the cost of declined requests and their retries, and the developer wants to know whether the new model is covered by the same billing rules.

Claude Platform's refusals and fallback pricing, which sets when a declined request is billed and what a retry on another model adds, lists both models. The supported models are:

- **Fable:** `claude-fable-5`, `claude-fable-5-1`, `claude-fable-5-2`
- **Mythos:** `claude-mythos-5`, `claude-mythos-5-1`, `claude-mythos-5-2`
- **Opus:** `claude-opus-5`, `claude-opus-5-5`, `claude-opus-5-6`
- **Sonnet:** `claude-sonnet-5-5`, `claude-sonnet-5-6`
- **Haiku:** `claude-haiku-5-5`

The logic can stay, but its price lookup must follow the upgrade, because a billed refusal is charged at the prices of the model that ran it.